**Sandbox-per-session removes the mount path collision**

Sandbox-per-session means starting a fresh container for every claimed work item in a self-hosted Claude Managed Agents environment. For memory stores it solves a conflict automatically. A store's path under `/mnt/memory/` is fixed by its name, so two sessions on one host can't mount the same store simultaneously. With a separate sandbox for each session, they no longer need the same path on the same filesystem. The container has to run the SDK worker, `EnvironmentWorker` (Python, TypeScript or Go), to mount stores.